An experienced developer grumbles to his team lead: why must he prove his identity and be supervised during an exam on a tool he uses every day? Anthropic's answer is that Claude certifications are used to make decisions. First, certified practitioner counts determine a firm's standing in the Claude Partner Network, Anthropic's network of partner firms. Second, those counts are relevant when companies vet who will work on their systems. According to Anthropic, a credential can only support such decisions if the assessment is rigorous and validates a person's applied skills. That is why every exam in the Claude Certification Program is proctored, meaning taken under supervision, and why test takers must validate their identity before beginning.